**One of our developers is leaving next month, and she has a personal API key in the Claude Console. My understanding is that her key dies once she's out of our organization. Is that correct, and what about keys on service accounts?**

That is correct. A personal key in the Claude Console acts as its user, and it stops working when that user leaves the organization. Anything still calling the API with her personal key will therefore lose access through that key when she leaves. Service account keys, which act as a service account instead of a person, have a different trigger: according to Anthropic's changelog, such a key stops working when its service account is archived.